**Q: Auto mode blocked a call in Claude Code. What does the message tell me?**

Claude Code 2.1.314 improved the messages that appear when auto mode blocks a call. A message now does three things. It names the command that was blocked. It says that Claude may retry and that auto mode checks again. And it points you to `/permissions` to review. In the same release, the review tab inside `/permissions` was renamed Recently blocked, so that is the name to look for when you follow the pointer. That tab refuses to approve a call that you can't read in full.